A QA startup runs an agent that clicks through customers' web apps to find broken screens. It worked on Claude Fable 5.1 through the Claude API. After the model ID changed to `claude-fable-5-2`, the requests began returning a 400 error.

The agent declares `computer_20251124`, the earlier computer use tool that lets a model operate a computer. Claude Fable 5.2 rejects that tool with a 400 error on every platform except Amazon Bedrock. The rejection therefore covers the Claude API, Claude Platform on AWS, Google Cloud, and Microsoft Foundry. A colleague who tested the same tool with Claude Fable 5.2 on Amazon Bedrock wouldn't have hit this error, because Bedrock is the one exception.

This is one of four breaking changes from Claude Fable 5.1. The startup fixes it by declaring the computer use toolset, `computer_toolset_20260801`, in place of the older tool.